A developer at a construction firm wrote a sanity check for a usage dashboard: one person's chat messages inside a single project should never exceed that person's chat messages overall. The check has started to fail.

The assumption doesn't hold for the List User Activity endpoint of the Claude Enterprise Analytics API. Under the project fix scheduled for November 24, 2026, results filtered by `project_id` can show a higher `message_count` and `distinct_conversation_count`, a later `last_activity_date`, and more users.

An unfiltered call counts some of those same messages in `chat_cowork_unified_metrics.sessions.message_count`. A user's chat `message_count` can therefore be larger with the filter than without it. The developer should drop or rework the check. The fix covers data for November 20, 2026 (UTC) onward and leaves earlier days as they were.